`code_execution_20250825`, `code_execution_20260120` and `code_execution_20260521` are the current versions of the code execution tool, the sandbox in which Claude runs Bash commands and works with files. They have one response format in common: each returns the same documented response blocks. Changing from one to another on the Claude API is therefore an update to the tool's `type` string, in any direction among the three:

```diff
- "type": "code_execution_20250825"
+ "type": "code_execution_20260120"
```

This shared format does not extend to the legacy `code_execution_20250522`, which returns `code_execution_result` blocks.